**Chat summaries and memory synthesis: storage in Claude's legacy memory**

Chat summaries and the memory synthesis are two kinds of data in Claude's legacy memory, still used by a small number of Team and Enterprise organizations. Chat summaries are stored alongside conversation data, follow the organization's existing retention policies, and are deleted when their conversation is deleted. The memory synthesis, which gathers key insights across chat history, is encrypted at rest and tied to the underlying conversations. It updates as conversations are deleted or, on Enterprise plans, expire under a custom data retention period.